**What is Beautiful.ai MCP? I saw it in the Claude marketplace and couldn't tell what it's for.**

Beautiful.ai MCP is the Beautiful.ai connector for the Beautiful.ai plugin. Its Claude marketplace listing carries the tagline "Build and edit presentations," and the listing has an "Add to Claude" button. The job it describes is making slide decks collaboratively: it builds and edits presentations with you, and that work takes place in the chat itself. Both halves of the tagline apply, since the connector can produce a new deck from your description and can also change decks afterward. Its tools include `create_presentation`, `create_slide` and `get_presentation`.